A solo advisor wants her prep document finished before lunch, even though a few choices were never settled, and she wants to clear those choices quickly afterward. Anthropic's Claude for Financial Advisors plugin handles this in the `/alts-brief` skill with a short section called "For the advisor". It names every question the brief was written around rather than waiting on. Each one must be a question she can answer in a word, not a default that Claude has noted. The skill contrasts two wordings: "I'll use trailing 12 months unless you say otherwise" states a choice, while "Is trailing 12 months the right window, or is there a prior brief to measure from?" asks one. The questions appear in the file and again in the chat, and the chat never stands in for the file.